**Error codes of List RBAC Role Permissions**

`error.details.error_code` is the response-body field where the Claude API endpoint `GET /v1/organizations/rbac_roles/{rbac_role_id}/permissions` (List RBAC Role Permissions, for role-based access control in Claude Enterprise organizations only) reports its specific errors. Three codes are defined:

| Code | HTTP status |
|---|---|
| `organization_type_not_supported` | 400 |
| `parent_organization_required` | 400 |
| `rbac_role_not_found` | 404 |

`rbac_role_not_found` means that no RBAC Role with the given ID was found. The endpoint can also return the API's general HTTP errors.